**Contract-Factory — Sociétés & SIREN: an overview**

Contract-Factory — Sociétés & SIREN is a plugin listed on the Claude marketplace at claude.com. Its purpose is to let a user look up official data on French companies. That data comes from France's National Business Register, known in French as the Registre National des Entreprises and abbreviated RNE. The listing's subtitle states the scope in one line: "Infos officielles des entreprises françaises (RNE)".

Two parties stand behind what a user sees. The RNE is the origin of the records, while the plugin and its data are provided by Contract-Factory, which describes itself as a French platform for forming and managing companies.

A lookup starts from one of two inputs: the company's name, or its SIREN, the number by which the plugin can identify a company. From there the plugin can return the company's full profile, which has seven elements:

1. legal name (dénomination)
2. legal form (forme juridique)
3. share capital (capital social)
4. registered office (siège)
5. APE/NAF activity code (code APE/NAF)
6. directors (dirigeants)
7. active or struck-off status (état actif/radié)

The last element shows whether the company is recorded as active or has been struck off, and the sixth names the people who direct it.

On cost and access, the listing makes two claims. Consulting the data is free, and the user needs neither a sign-up nor an account. The English text puts the second point as "No sign-up, no account required."